**Troubleshooting: expecting Anthropic to run Claude's memory or bash tool**

**Problem.** A developer on Claude Platform has used web search, where declaring the tool was enough, and assumes that memory and bash work the same way. The application contains no shell for bash commands and no storage for memory.

**Cause.** Web search is a server tool, which Anthropic executes on its infrastructure. Memory and bash belong to the other category of built-in tool, the client tools, and these run where the developer's code runs. What Anthropic supplies for a client tool is the schema: it publishes the schema and trains Claude on it. In shape, a client tool matches a custom tool, and the developer's code still carries out the calls.

**Fix for bash.** The bash tool gives Claude a persistent bash shell for executing commands. That shell has to be run by your application, so add it there.

**Fix for memory.** The memory tool lets Claude read and write memory across sessions. Set up storage for it, since providing storage is your job. Four of the SDKs ship a helper that handles Claude's memory calls against your storage, so check whether your SDK is one of them before writing that handling yourself.

**What not to do.** Don't write your own schema for either tool. The schemas for memory and bash are built into Claude, and that is the work that client tools remove compared with custom tools.